**`workflows.enabled.predefined_agents` in the `anthropic_beta_agents` data source**

`items.multiagent.multiagent_20261001.workflows.enabled.predefined_agents` is a list in the `anthropic_beta_agents` data source of the Anthropic Terraform provider, which is in public beta. It contains predefined agents, meaning saved agents that a workflow run's plan can use, each resolved to a specific version. Every entry has two read-only fields: `id`, a String, and `version`, a Number.

```text
items.multiagent.multiagent_20261001.workflows.enabled.predefined_agents  (Attributes List)
  id       (String)
  version  (Number)
```